**Code review: serving a Claude Code skill from an MCP server**

The change under review moves a team's local deploy skill to an MCP server, which will now provide it to Claude Code. The submitted `SKILL.md` reads:

```yaml
---
name: deploy
description: Deploy the application to production
context: fork
---

Deploy the application in ${CLAUDE_PROJECT_DIR}:
1. Run the test suite
2. Build the application
3. Record ${CLAUDE_SESSION_ID} in the deploy notes
```

**Comment 1: `context: fork` has no effect here.** In a local skill, this line runs the skill in its own subagent context. The server supplies an MCP skill's content, so Claude Code ignores `context`. The complete list of ignored frontmatter fields is `allowed-tools`, `disallowed-tools`, `hooks`, `model`, `effort`, `context`, `agent`, `background`, `shell`, `paths`, and `metadata`. If the subagent run matters, keep this skill local.

**Comment 2: both placeholders need rewriting.** Substitution of `${CLAUDE_PROJECT_DIR}` and `${CLAUDE_SESSION_ID}` is a local-skill feature that an MCP skill can't use. Reword the opening line and step 3 so that they don't depend on substituted values. Two other body features are unavailable for the same reason: `!` commands and `@` file references.

**Comment 3: state the version requirement in the rollout notes.** Teammates need Claude Code v2.1.331 or later to use skills from an MCP server. Anyone who receives skills through a claude.ai connector needs v2.1.347 or later.

**Comment 4: supporting files come from the server.** If a checklist or reference file is added later, Claude will read it from the server as an MCP resource.